**Q: What format is the ID of an `anthropic_external_key`, and what else does it expose as read-only?**

The format depends on the platform. For the `anthropic_external_key` resource in the Anthropic Terraform provider, the read-only `id` identifies the CMEK external key config and is a tagged ID prefixed `ekey_`. On Claude Platform on AWS, it can instead be an AWS KMS key's ARN, so code that reads the value shouldn't assume the prefix.

The resource has three other read-only attributes. `created_at` and `updated_at` are strings, and `attachment` shows whether any live or archived workspace uses the config to encrypt its data.